**Q: I'm budgeting for Claude Managed Agents for Amazon Bedrock and I've added a line for a platform fee on top of model usage. That's how it's priced, isn't it?**

A: No, that line can come out. Anthropic's public preview announcement for Claude Managed Agents for Amazon Bedrock states that there is no additional charge for Claude Managed Agents. You pay for two things. The first is Claude model usage, including your agents' usage, at existing Amazon Bedrock pricing. The second is the AWS resources your agents use, at their existing pricing. All of it is billed through your AWS account.